**Couldn't the find agent just rate its own findings?**

*A separate triage call in the Claude Cookbook vulnerability detection agent looks like overhead to me. Why not fold it into the hunt?*

Re-verifying and re-scoring findings independently of the find agent catches overconfidence cheaply, so that Python Claude Agent SDK tutorial (April 22, 2026, using `claude-opus-4-7`) keeps triage as its own pass. Its find agent is tuned for recall, and its output usually contains duplicates (one root cause reached from two paths) and occasionally a finding that doesn't hold up.

Triage is a fresh `query()` call that re-reads the code, checks each finding against the actual lines and collapses duplicates by root cause. It deliberately inherits no severity scores from the finder, deriving severity from reachability across the threat model's trust boundaries.